**My vault file looks nearly empty. Did I miss a field?**

*A colleague's `vaults/team.yaml` for Managed Agents has just a display name. I figured the secrets were stripped out and I should add them back before running `ant apply`.*

Nothing is missing, and you shouldn't add them. For the Anthropic CLI's `ant apply` (2.18.0 or later), a vault file defines only the vault container. It holds `display_name`, plus metadata, and never a credential:

```yaml
# vaults/team.yaml
display_name: Team vault
```

Applying it creates or updates the container and records its ID in `claude-lock.json`. Credentials have a separate command, `ant beta:vaults:credentials create`, whose required `auth` field holds the secret, and they stay out of the vault file in your repo.